# How to Inspect the `web_fetch` Settings of a Managed Agents Agent on Amazon Bedrock with Terraform

`anthropic_beta_bedrock_agent` is a data source in the Anthropic Terraform provider (public beta software) that reads a Managed Agents agent on Amazon Bedrock. These steps show where it reports the configuration of the `web_fetch` tool.

1. **Identify the agent.** Supply the required `agent_id`. The optional `version` selects an agent version, and omitting it returns the most recent one.

2. **Find the config.** The settings are at `tools.agent_toolset_20260401.configs.web_fetch`, which has six attributes, all read-only.

3. **Check the two basic attributes.** `enabled` is a Boolean, and `permission_policy` is a nested attribute holding the permission policy for tool execution.

4. **Read the domain lists and the token value.** `allowed_domains` and `blocked_domains` are each a List of String, while `max_content_tokens` is a Number.

5. **Interpret `url_sources`.** This nested attribute states which sources contribute URLs that the tool may fetch. It always comes back in the object form. When it has not been set its value is null, and a null value allows every source. Do not read null as meaning that fetching is blocked.

6. **Expect less from `glob`, `grep` and `read`.** Their configs, found beside `web_fetch` under `tools.agent_toolset_20260401.configs`, stop at step 3. Each exposes only `enabled` (Boolean) and `permission_policy` (Attributes), both read-only, with no domain lists, no `max_content_tokens` and no `url_sources`.

The provider's beta notice warns that breaking changes may require updates to your configuration as development continues.